**Design note: per-user and machine policy for `remoteFileDownloads` on Windows**

Claude Desktop's `remoteFileDownloads` key decides whether users may download `all`, `limited`, or `none` of the files from an SSH host or a WSL Code session. On Windows, a policy can live in the per-user registry hive (`HKCU`) or the machine hive (`HKLM`), and the choice affects whether an organization's value holds.

Start with the Enterprise Admin Console. Its value governs the device except in one situation: the device has a profile or policy that holds `remoteFileDownloads` and consists only of app-behavior keys, a category that leaves out inference provider and bootstrap keys. That profile's value then wins.

The gap appears on a Windows device without any machine policy. There, a per-user policy in `HKCU` counts as such an overriding policy. Anyone able to write to `HKCU` can place `all` in it and defeat a console setting of `none`.

A machine policy closes the gap in two ways. Users can't edit a machine-scoped policy, unlike the in-app configuration window, where the value is theirs to change. And while `HKLM` holds `remoteFileDownloads`, Claude Desktop applies nothing at all from `HKCU`.

That second property has a cost. Settings that an administrator previously delivered through `HKCU` stop applying too, so everything in the per-user policy has to move into the machine policy before the key is deployed there.

Setting `none` does not make a security boundary either way. Users can still open those files in Claude Desktop, and Claude can still read them; the SSH user's rights on the host decide what is reachable.